**Q: Only admins can edit design systems in Claude Design, correct?**

That's not the case. Creating and editing design systems is open to any member who has access to Claude Design. A design system is what keeps an organization's projects true to its brand, typography, color palette, and component patterns.

Tighter control is available on the Enterprise plan, where admins can restrict three actions:

- publishing design systems
- setting the organization's default design system
- deleting design systems

So an Enterprise admin can, for example, leave members free to build and edit design systems while limiting who is allowed to publish one or make it the organization default.